Juggling a dozen open items before month end, an accounts payable specialist wants help that is his alone, something that follows his own workload. His company is considering monday, the AI workspace listed in the Claude Marketplace as powered by Claude. The feature that matches his wish is Sidekick, monday's personal assistant. The listing presents it as "a personal assistant for every task" and says that Sidekick "knows what you're working on and helps you get it done." It appears in the listing as a separate item from monday's ready-made or custom agents, which join a team and are assigned and reviewed like teammates.